# Questions and answers about Docusign for Claude

**Where is the Docusign plugin found, and how is it added?**
It is listed in the Claude marketplace at claude.com/marketplace/plugins/docusign. The listing has an "Add to Claude" button, which is how the plugin is added.

**What one-line description does it carry?**
The tagline is "Intelligent, secure contract management by Docusign".

**Which of its tools concern users and accounts?**
Four do: `getUserInfo`, `getUser`, `getUsers` and `getAccount`. The singular `getUser` and the plural `getUsers` are separate tools, and `getUserInfo` is a third. These four stand at the top of the listing's tool list.

**Which tools have agreements as their subject?**
The Docusign plugin includes `getAllAgreements`, `getAgreementDetails`, `getAgreementFilterSkill` and `getEnvelopeVsAgreementSkill`. The last two are the only tools in the plugin whose names end in "Skill".

**Does the plugin have tools for workflows?**
Yes, it has four: `getWorkflowsList`, `getWorkflowTriggerRequirements`, `triggerWorkflow` and `getWorkflowInstancesList`. They are the final entries in the list.

**Are the two workflow tools that end in "List" the same tool?**
No. The listing names `getWorkflowsList` and `getWorkflowInstancesList` separately. The first name refers to workflows and the second to workflow instances.

**Do all twelve of these tools begin with "get"?**
Eleven of them do. Among the user, account, agreement and workflow tools, `triggerWorkflow` is the only name that starts with a different verb.